The finance team's fiscal year starts in February, and Omar, the controller, has corrected Claude on this in his one-to-one conversation. A week later a colleague asks about "Q1" in #finance-team and gets an answer that ignores the correction.

Claude Tag treats the two places differently. A preference or correction saved in a direct message (DM) shapes only that DM. Said in a public channel, the same preference or correction helps everyone in that channel. What Claude learns in a DM is never added to the notes Claude shares across the workspace.

Since the fiscal calendar concerns the whole team, Omar should tell Claude about it in #finance-team, a public channel. A purely personal preference, such as how he likes his own summaries laid out, can stay in his DM.